A `projected` volume, here called `anthropic-token`, delivers the pod's JWT for Claude API Workload Identity Federation (WIF) on Kubernetes. The pod names its service account, requests a token for the audience `https://api.anthropic.com`, and mounts the volume read-only:

```yaml
spec:
  serviceAccountName: inference-worker
  volumes:
    - name: anthropic-token
      projected:
        sources:
          - serviceAccountToken:
              audience: https://api.anthropic.com
              expirationSeconds: 600
              path: token
  containers:
    - name: app
      image: your-registry/inference-worker:latest
      env:
        - name: ANTHROPIC_IDENTITY_TOKEN_FILE
          value: /var/run/secrets/anthropic.com/token
      volumeMounts:
        - name: anthropic-token
          mountPath: /var/run/secrets/anthropic.com
          readOnly: true
```

The mount path plus `path: token` yields the file location that `ANTHROPIC_IDENTITY_TOKEN_FILE` points to.